**Q:** A colleague keeps writing things like `cost_code = CC-4410` next to our claude.ai projects and calling it a tag. Is `cost_code` the tag, or is `CC-4410`?

**A:** They are the two halves of one project tag. In Claude Enterprise, a project tag is a label that your organization puts on a claude.ai project. It consists of a tag key, here `cost_code`, and a value, here `CC-4410`. The key says what kind of label it is, and the value is what a particular project carries. Several projects can share a value: Market analysis and Contract review could both be `CC-4410`. The Usage and Cost Analytics API can group usage and cost by project tag, a beta feature available only to Claude Enterprise organizations.